**Feature spec: an internal "Dreams" dashboard**

*Purpose.* Give operators one screen for the dreams in our workspace. Dreams are Claude Managed Agents jobs (research preview) that reorganize an agent's memory store using past sessions. The backend uses the Python SDK.

*Table.* Rows come from the list call, which returns non-archived dreams with the newest first:

```python
for listed_dream in client.beta.dreams.list(limit=20):
    print(listed_dream.id, listed_dream.status)
```

The page-size selector maps to `limit`, which defaults to 20 and cannot exceed 100. The "next" control uses the `page` cursor.

*Archived toggle.* Default listings omit archived dreams, so switching the toggle on sets `include_archived` to `true`. Bookmarked detail links keep working after archiving, since an archived dream remains readable by ID.

*Status labels.* Show `pending` as "Queued" (created, waiting) and `running` as "Processing". Refresh the token column on `running` rows, because `usage` updates as the pipeline works.

*Live panel.* For a `running` dream, stream the events of the session given in `session_id` to display what the dream is reading and writing in real time. For finished dreams, the panel shows the same session's transcript, which survives because the session is archived rather than deleted at a terminal state.

*Archive button.* On a `pending` or `running` row, a direct archive returns 400. The button there reads "Stop and archive" and makes two calls in order: `client.beta.dreams.cancel(dream.id)`, which sets `canceled` immediately, followed by `client.beta.dreams.archive(dream.id)`.